Customers calling Claude through Microsoft Foundry who want a zero data retention arrangement start by contacting their Microsoft seller or their Anthropic account team. The arrangement to request is legacy zero data retention, abbreviated Legacy ZDR. Hosting option is no obstacle, since both Hosted on Anthropic and Hosted on Azure support it. Asking doesn't guarantee it, though: Legacy ZDR is offered only to eligible customers, and Anthropic has to approve the request.